**Briefing: Claude Design and the Code with Claude session about it**

*The product.* Claude Design is a design tool. A person using it states what they want in plain language, and the tool produces the output. Anthropic's description of a Code with Claude session puts it this way: "Claude Design lets you describe what you want in plain language and get production-quality outputs." The phrase "production-quality" is Anthropic's own characterization of the results.

*The brand claim.* The same description calls Claude Design "a design tool that ships in your brand," which means that the work comes out in the brand of the person using the tool.

*The builders.* According to Anthropic, a small team built Claude Design.

*The session.* "Designing with Claude: from prompt to production" was a session at Code with Claude, and its subject was how that small team built the tool. The words "from prompt to production" appear both in the session's title and in its description, and they name the span that the tool is said to cover. The prompt is the user's plain-language request, and production is the stage at which the work ships.

*The recording.* The session's page on claude.com includes a "Watch recording" link.